Outtake's Recon Agent is an autonomous cyber investigator built with Claude Code and the Claude Agent SDK. One lesson from its construction, reported in Anthropic's July 22, 2026 article on the project, concerns the filesystem. A filesystem gives a long-running agent memory that survives compaction, the condensing of an agent's context during a long session. Agents are typically handed very specific, nuanced tools, but the article says that a filesystem, together with the ability to write, read and run code, helps an agent respond to obstacles.